Marek maintains an automation script for his organization's encryption key records on the Claude API. He has added a dropdown for where data resides and is about to fill it with a list of world regions.

The setting he is modeling is the `geo` body parameter of the Claude API's Update External Key endpoint, `POST /v1/organizations/external_keys/{external_key_id}`. It sets the data residency geo of an external key config. The parameter is optional and accepts `"us"` or null; `us` is the only supported geo, so his list shrinks to a single value. Timing matters too: once any workspace references the config, `geo` can no longer be changed.

```bash
curl https://api.anthropic.com/v1/organizations/external_keys/$EXTERNAL_KEY_ID \
    -H 'Content-Type: application/json' \
    -H 'anthropic-version: 2026-10-21' \
    -H "Authorization: Bearer $ANTHROPIC_API_KEY" \
    -d '{"geo": "us"}'
```

If the script omits `geo`, the stored value is left as it is.